# Comparing outcomes: how Claude Desktop treats deprecated configuration after the cut-off

Claude Desktop v1.40609.0 (2026-08-27) gave its deprecated configuration forms one deadline, October 7, 2026, 12:00 PM Pacific Time. Users got an in-app warning from September 10, 2026, which administrators could hide with `disableConfigDeprecationWarnings`. The final reminder in the last 24 hours could not be hidden with that key. The consequences after the deadline differ by key, and four cases show the range.

*A setting reads `false`.* `enduserAttribution` gave way to `endUserAttribution` (capital U). Under the old spelling, end-user attribution stays off.

*A whole class of tools is blocked.* `orgPluginSettings` in the `{ "mcpServers": {…} }` record form is rejected, and all plugin-delivered MCP tools are blocked until it is rewritten as an array of `{ "serverName", "tools": [{ "toolName", "permission" }] }` entries. Desktop 1.15200.0 and later read the array. Older desktops ignore it and enforce no tool locks.

*One connector is unavailable.* A `managedMcpServers` entry in an old form is rejected until rewritten. These are among the corrections:

- `scopes` becomes `scope`, one space-separated string.
- `oauth` becomes `true` or an oauth object instead of a number or string.
- `oauth.scopes`, or a list-valued `oauth.scope`, becomes a single `oauth.scope` string.
- `transport: "builtin"` is removed, and built-in Microsoft 365 or GitHub entries carry no `transport`.
- A non-built-in entry without a transport gains `transport: "http"`, `"sse"` or `"stdio"`.

*The result depends on what reads the value.* The `source` field in a `managedMcpServers` entry should also be removed. The desktop ignores it, while a customer-run Apps Gateway refuses it.